**My OAuth provider lists the claims it expects: iss, aud, sub, scope. Where do those go in Claude Tag, and how long does the JWT last?**

Each claim has a field in `auth` on an `oauth2_jwt_bearer` credential in the Claude Tag API (beta, Claude Enterprise organizations only). `issuer` fills `iss` and `audience` fills `aud`; both are required. `subject` fills `sub` and `scope` fills `scope`; both are optional. The optional integer `jwt_lifetime_seconds` controls how long the JWT stays valid. It defaults to 300 and accepts 1–3,600.

Check how your provider reads scope. Claude Tag sends it only inside the JWT, so a service that doesn't look for it there can issue an access token with more or less access than you requested.